Running an MCP server locally, for a command-line tool, local development or subprocess integration, takes one import and two statements on v1 of `@modelcontextprotocol/sdk`. One statement creates the transport and the other awaits `server.connect(transport)`, where `server` is an `McpServer` instance. In the Node/TypeScript guide of Anthropic's mcp-builder skill, written for existing v1 projects, the import path is `@modelcontextprotocol/sdk/server/stdio.js` and the class is `StdioServerTransport`.

```typescript
import { McpServer } from "@modelcontextprotocol/sdk/server/mcp.js";
import { StdioServerTransport } from "@modelcontextprotocol/sdk/server/stdio.js";

const server = new McpServer({
  name: "service-mcp-server",
  version: "1.0.0"
});

const transport = new StdioServerTransport();
await server.connect(transport);
```